According to Anthropic's guide "How to prepare for AI-driven code modernization projects," many of its promotion policy rules front-load the hours of subject matter experts (SMEs) by engaging them early. Their feedback tunes the certificate (the conditions every change must meet) and the agentic workflow before the full modernization begins. Their sign-off on sample outputs becomes further justification for a lighter review path where there is high confidence. The guide describes this as the reverse of the traditional, non-agentic pattern, where review happens at the end.